**Where an ID like `cart_abc123` goes**

A value shaped like `cart_abc123` is an example of the tagged ID that identifies an Artifact in Anthropic's Compliance API. When downloading one version's content, this ID is placed in the URL directly after `/artifacts/`, ahead of the `/versions/` segment:

```
/v1/compliance/apps/code/artifacts/cart_abc123/versions/{version_id}
```

That slot is the string path parameter `artifact_id` of the Download Code Artifact Version Content endpoint. If no such Artifact exists, or the API key cannot read it, the response is a `404`.